# Changing Betas: What Happens to `speed: null` in Claude Server-Side Fallback

Two beta versions of server-side fallback in the Claude API read a null `speed` differently. A fallback entry names a model that can take over a refused request, and its optional `speed` controls how that attempt runs. Check your entries before you switch betas in either direction.

| Entry's `speed` | `server-side-fallback-2026-06-01` | `server-side-fallback-2026-07-01` |
| --- | --- | --- |
| `null` | Treated as not set | Standard speed |

Being treated as not set matters for a request that asks for fast mode. An entry with no `speed` runs fast where fast mode is available and has room, and at standard speed otherwise. Under the June beta, a null entry can therefore run fast, while the same entry under the July beta runs at standard speed. An entry with `speed: "standard"` runs at standard speed, so it avoids this difference.

To find the affected entries, search your code for the spelling that your SDK uses for a null speed:

- **Go:** `ExtraFields: map[string]any{"speed": nil}`
- **Java:** `.speed(Optional.empty())`
- **Rust:** `Nullable::Null`
- **TypeScript:** `{ model, speed: null }`
- **PHP:** `BetaFallbackParam::with(model: $model)->withSpeed(null)`
- **Python:** `{"model": model, "speed": None}`
- **C#:** `new BetaFallbackParam(model) { Speed = null }`
- **Ruby:** `{model: model, speed: nil}`

For every match in a server-side configuration, note which beta the request sends and decide whether that model should be able to run fast. If it should never run fast and the request stays on `server-side-fallback-2026-06-01`, change the entry to `"standard"`.